**Not enough room for large working files**

Researchers at a mapping institute give Claude big data exports, and the space for its working files fills up partway through a job. They have been splitting exports by hand. Their administrator, Yuki, never configured any storage size.

Claude Desktop on third-party (3P) deployments keeps a disk per user for Claude's working files, and the key `workspaceVmDiskSizeGB` ("Workspace VM disk size", since 19.9903.0) sets its size. Unset means 10 GB, which is what the researchers have. The value is an integer from 10 to 100:

```json
{ "workspaceVmDiskSizeGB": 40 }
```

Yuki should choose the number carefully, because lowering it later does not shrink a disk. The name also depends on the version: before Claude Desktop 19.28495.0 the key is called `coworkVmDiskSizeGB`. Later versions read both names, so devices still on an earlier release need the old one.